**Showing a query's final answer in a notebook**

After a city's ReAct agent finishes working on a question, the answer text still has to be pulled from the result and shown. Anthropic's Claude Cookbook tutorial "Multi-document agents", a Python and LlamaIndex notebook published March 2, 2024 that gives each city document its own agent, stores the result of `query_engine.query(...)` in a variable named `response`. It then wraps the text in a `<p>` tag styled at 20px and displays it through `IPython.display`:

```python
from IPython.display import HTML, display

response = query_engine.query("Summarize about the sports teams in Boston")
display(HTML(f'<p style="font-size:20px">{response.response}</p>'))
```

The answer text itself comes from the returned object's `.response` attribute.